# Decision guide: which docx skill workflow fits the request?

The docx skill in the resume-generator demo of anthropics/claude-agent-sdk-demos gives Claude a decision tree for Word documents. The first question is whether the task is to read, create or edit.

**If only the text needs reading,** the document is converted to markdown with pandoc. Pandoc preserves document structure and can show tracked changes. Its `--track-changes` option accepts `accept`, `reject` or `all`.

```bash
pandoc --track-changes=all path-to-file.docx -o output.md
```

**If the document does not exist yet,** the tool is docx-js, which creates Word documents from JavaScript or TypeScript. Claude writes a file built from the Document, Paragraph and TextRun components and exports the .docx with `Packer.toBuffer()`.

**If an existing document must change,** the tool is the Document library, a Python library for manipulating OOXML, the XML inside Word files. It takes care of infrastructure setup automatically, supplies high-level methods for common operations, and gives direct access to the underlying DOM when a scenario is complex. The workflow then depends on who owns the document and what kind it is:

| Situation | Workflow |
|---|---|
| One's own document, simple changes | "Basic OOXML editing" |
| Someone else's document | "Redlining workflow" (recommended default) |
| Legal, academic, business or government document | "Redlining workflow" (required) |

Redlining means making edits as tracked changes. The skill's redlining workflow plans the full set of changes in markdown first and implements them in OOXML afterward, and it marks as critical that all changes be implemented systematically. Related changes go into batches of 3-10, a size chosen to keep debugging manageable without losing efficiency. Every batch is tested before work on the next one begins.